Every deploy restarts Owen's billing agent, and each time it forgets where it left off, because he kept its position in memory. Payments made during the restart go unnoticed.

A client of MCP Events (`io.modelcontextprotocol/events`, a Beta extension of the Model Context Protocol) should persist cursors. A cursor is the opaque, server-defined position in the event stream. Owen stores the latest one durably for each subscription and, after a restart, resubscribes with it so that delivery resumes from that point.

Resumption isn't always complete. When the server can't serve from the stored position, it answers with `truncated: true`. Owen's client treats that flag as a possible gap in what it received. Where the gap matters, as it does for payments, the agent re-reads the authoritative state with tools instead of trusting the stream alone.